Lack of CORS support on the token endpoint shapes how a web app with no server integrates signing in with Claude, which is in beta. Such an app needs a back end added to it. With that server in place, the correct client type for its OAuth app is the confidential client. This holds even though browsers appear under **Public client** in the Claude Console.